**Where did the transport and proxy types go? `anthropic` Python SDK 1.x, both sync and async clients.**

Take them from `httpx2`. Version 1.x moved the SDK's HTTP layer from `httpx` to `httpx2`, its maintained fork, and removed four type aliases that 0.x carried. Two were public names on the `anthropic` package and two lived in `anthropic._types`.

| Removed in 1.x | Use instead |
|---|---|
| `anthropic.Transport` | `httpx2.BaseTransport` |
| `anthropic._types.AsyncTransport` | `httpx2.AsyncBaseTransport` |
| `anthropic.ProxiesTypes` | `httpx2.Proxy` |
| `anthropic._types.ProxiesDict` | `httpx2.Proxy` |

Any import of a removed alias breaks after the upgrade, so replace the imports together with every place where the alias is referenced. Note the package name when you edit: the replacements come from `httpx2`, with the trailing 2.